Hiroshi's search tool for a library catalog returns every match at once, and common queries produce enormous replies. He needs a way to hand back results in manageable pieces.

Two items in the quality checklist of the mcp-builder skill's Node/TypeScript SDK v2 guide (anthropics/skills) apply to his Model Context Protocol (MCP) server. List and search tools should paginate: they accept `limit` and `offset` and return `next_offset` in the result. A call in the guide's self-check script passes a limit this way:

```typescript
const search = await client.callTool({
  name: "example_search_users",
  arguments: { query: "john", limit: 5, response_format: "json" }
});
```

The second item concerns size. Responses should stay under `CHARACTER_LIMIT`, and the checklist specifies the method: return fewer items. Hiroshi adds the two paging arguments, returns `next_offset`, and reduces the item count when a reply would go over the limit.